Virtual multiplex immunofluorescence means spatially resolved protein-marker channels that are predicted from a routine H&E histology slide. Researchers working in Claude can obtain such predictions, for research use only, through the Strand AI connector. The capability that produces them is named Lattice, and it is the first one that the connector offers.